**No system prompt at all in my Claude Agent SDK app. With nothing overriding the defaults, Claude Opus 5 still gets Claude Code's delegation guidance, correct?**

No. Claude Code adds its own delegation instruction on Claude Opus 5 only when you use the `claude_code` system prompt preset. Omitting the system prompt leaves it out, and so does a custom system prompt. In either case you supply the instruction yourself, for example:

```text
Delegate to a subagent only for large tasks that are genuinely independent and parallelizable, such as a wide multi-file investigation. Do not delegate work you can finish yourself in a handful of tool calls, and do not use subagents to verify or double-check your own work. If one subagent can complete the task, use one rather than several, and keep spawn counts low.
```